A team building a database-migration script generator tested it at two reasoning depths on the Claude API. Most tasks passed at both, but a group of multi-table migrations passed only at the higher one. Paying the higher price for everything seems wasteful.

This is a mixed effort curve, where some tasks flip between values of `output_config.effort`. The flipped tasks should be named, because they are the candidates for two further levers.

The first is re-running failures at higher effort. It needs a usable failure signal, such as tests: run everything low and re-run only what fails, pricing in the checker and the doubled wall-clock time on failures. The second is varying effort per user turn, raising it only for turns that need it. The per-message form keeps the cached prefix, where it is accepted, and something must decide which turns are hard. The eval validates the choice.